A legal team whose playbook has just one "standard position" field for liability caps should see this note in its SaaS review: "Your playbook has a single cap position — consider splitting into direct/indirect/carveouts/base for more precise review." The four parts are a direct cap expressed as a multiple of fees, whether indirect damages are excluded, capped or uncapped, which carveouts are acceptable above the cap, and which cap base definition is acceptable. Claude is instructed to raise the point by the saas-msa-review skill in Anthropic's claude-for-legal repository, which expects the team's practice profile to cover each part.